Tool calling, guided generation, streaming and `respond(to:)` are things Swift developers already do with Apple's on-device model through `LanguageModelSession`. All four carry over unchanged in usage when the model behind the session is Claude running server-side. This works because Claude has been given a conformance to `LanguageModel`, the protocol in Apple's Foundation Models framework. The conformance is supplied by a beta Swift package called Claude for Foundation Models, published at `github.com/anthropics/ClaudeForFoundationModels`.